**Q: Generating a fresh CA for a Claude Enterprise MCP tunnel. Which elliptic curve?**

Use ECDSA P-384 for a new certificate authority (CA). More generally, an ECDSA key on the tunnel's CA must be on one of three named curves: P-256, P-384, or P-521. The last one is 521, not 512.

An existing ECDSA CA on P-256 or P-521 meets the curve requirement too, while any other curve doesn't. Choosing ECDSA P-384 also satisfies the key type under both certificate options: **Your own CA** accepts ECDSA only, with no passphrase, and **Your own server certificate** accepts ECDSA or RSA of 2,048 bits or larger.